**Requesting a 1-hour prompt cache on Amazon Bedrock in Claude Code**

An Amazon Bedrock user who wants Claude Code to request a prompt cache lifetime of one hour should set `ENABLE_PROMPT_CACHING_1H` to `1`, keeping in mind that cache writes at this lifetime cost more. A Bedrock-specific name exists as well, `ENABLE_PROMPT_CACHING_1H_BEDROCK`, but it is deprecated. Sessions that run through the Claude apps gateway are unaffected by that deprecated variable, and this stays true when Amazon Bedrock is the gateway's destination.